To keep an incoming legal letter, its analysis and any reply together, Anthropic's Litigation Counsel Plugin (litigation-legal, in the GitHub repository anthropics/claude-for-legal) gives each item one folder. The analysis of scope, merit, options and recommendation goes in `triage.md`. The original document is stored as `incoming.pdf`, though an .eml file, a .docx file, or a link or pointer also serves. A drafted reply exists only if the company responds; it starts as `response-v1.docx` and moves to v2 and v3 with iteration. The folder holding all three is `inbound/[slug]/`, named with the item's slug.